**Q: If I turn off a tool at runtime in my MCP server, do I have to tell the client myself? I'm on v2 of the TypeScript SDK.**

No. In v2 of the MCP TypeScript SDK (`@modelcontextprotocol/server`), `registerTool`, `registerResource`, and `registerPrompt` each return a handle, and changing that handle sends the matching `list_changed` notification. On a tool handle, `disable()`, `enable()`, `update()`, and `remove()` all send `notifications/tools/list_changed`:

```typescript
const exportTool = server.registerTool(
  "example_export_data",
  { description: "Export workspace data (export-enabled plans only)" },
  async () => ({ content: [{ type: "text", text: "Export started" }] })
);
exportTool.disable(); // Sends notifications/tools/list_changed
```

Servers behind `createMcpHandler` work differently: each request gets its own server instance there, so changes are published through the handler.